Each morning before the help desk opens, Priyanka's script sends the long equipment manual to Claude with a throwaway question, just so the material is stored for reuse before staff start asking real questions. She then discards the reply, which feels wasteful.

The beta Claude Messages API has a direct way to do this. Setting `max_tokens` to `0` in a `POST /v1/messages` request populates the prompt cache without generating a response. Zero is a valid value, because the parameter's minimum is 0.

Her warm-up request changes in one field:

```json
"max_tokens": 0
```

With that setting, the model writes no answer for her to throw away. Later requests from help desk staff need a `max_tokens` value above zero, since that parameter sets the most tokens the model may generate before stopping.